**Q: I'm cautious about tools rewriting my settings. Will regulatory-legal's customize skill check with me before saving anything?**

Its instructions say so. The customize skill in the regulatory-legal plugin, from Anthropic's claude-for-legal repository, gives Claude a fixed sequence for making a change:

1. Show the current value.
2. Ask for the new value.
3. Explain what changes downstream.
4. Confirm.
5. Write it to the config.

The write comes last, after you have heard the downstream effects and confirmed. One of the skill's guardrails is also "One change at a time", which tells Claude not to re-ask the whole cold-start interview. After a change is saved, Claude is to say that your next output will reflect it and ask whether there is anything else.